**How does Bedrock learn where to deliver one customer's retained transcripts? The bucket and KMS key exist, but nothing connects them yet.**

You save them on that end customer's Bedrock project. A platform offering Enterprise Frontier Safeguards (EFS) on Amazon Bedrock runs this for each project, not once for its account:

```bash
aws bedrock put-project-data-retention-storage \
  --project-identifier "$PROJECT_ID" \
  --model-provider anthropic \
  --storage-destination customer_managed \
  --storage-configuration "kmsKeyArn=arn:aws:kms:us-east-1:111122223333:key/1234abcd-12ab-34cd-56ef-1234567890ab,s3BucketArn=arn:aws:s3:::amzn-s3-demo-bucket,s3BucketOwner=111122223333" \
  --region us-east-1
```

`PROJECT_ID` is the ID that AWS returned when you created the project. Replace the key ARN, bucket ARN and owner account ID with the real values. A `ConflictException` here means that Anthropic's approval hasn't reached AWS yet, so wait a few minutes and run the command again.